**Q: Sometimes auto mode blocks a command and Claude Code shows me a prompt, and sometimes no prompt comes. What decides it?**

It depends on whether auto mode gave a reason. Claude Code 2.1.353 (December 18, 2026) improved the prompt that follows a command blocked by auto mode, in two ways. First, the prompt comes up only when auto mode gives a reason for the block, so a block without a reason brings no prompt. Second, when the prompt does appear, it shows Claude's description of the command.

A missing prompt therefore doesn't mean that the command was allowed. Auto mode may have blocked it without giving a reason.